Which models get beta access to thinking between tool calls on Microsoft Foundry depends on who hosts the deployment. Hosted on Anthropic, the Messages API beta for interleaved thinking covers both Claude Opus 4.5 and Claude Haiku 4.5. Hosted on Azure, Claude Opus 4.5 is not listed, and the beta entry holds one name, Claude Haiku 4.5. In either case the beta works only together with the deprecated extended thinking.